**Q: What has to exist before the `/claude-api hillclimb` flow will start tuning my Claude-powered invoice parser? Right now I paste a few invoices into a notebook and eyeball the output.**

You need a runnable eval script, and the flow treats it as a hard prerequisite. Hill-climbing means running an eval, reading the failures, changing the codebase and running again until the score stops moving or the budget runs out, so the eval must be repeatable. It has to be a command-line program that exercises your app against a fixed set of prompts, prints a score, and writes per-case results. Eyeballing notebook output does not qualify. Expect `/claude-api hillclimb` to ask for the exact command and for the location of the per-case results.